**Login wizard and manual setup: which fits whom**

The login wizard and the manual setup are the two paths for connecting Claude Code to Amazon Bedrock, and they suit different situations. The wizard is for an individual who signs in with their own Amazon Bedrock credentials. The manual setup uses environment variables and fits cases such as CI or a scripted enterprise rollout. When deploying Claude Code across a team, use the manual setup steps and pin your model versions before rolling out.